Oleg's migration tool starts each session by planning. Once he has read the plan, he wants to move that same running session into the mode that skips permission prompts.

In the TypeScript Agent SDK, `setPermissionMode()` switches a session's permission mode, but this particular switch needs preparation. The `query()` option `allowDangerouslySkipPermissions`, a boolean that defaults to `false`, is required to switch a session that started in another permission mode to `bypassPermissions` mode through `setPermissionMode()`. Oleg includes it in the options when he starts the session:

```typescript
import { query } from "@anthropic-ai/claude-agent-sdk";

const session = query({
  prompt: "Plan the schema migration",
  options: {
    permissionMode: "plan",
    allowDangerouslySkipPermissions: true,
  },
});
```

If some commands must stay blocked after the switch, he can add scoped `disallowedTools` rules such as `"Bash(rm *)"`. Those deny matching calls even in `bypassPermissions` mode, for the command as written.